**An inherited TypeScript service of ours uses a client called `AnthropicVertex`. Where does it come from, and what does it connect to?**

`AnthropicVertex` is the Anthropic TypeScript SDK's client for Claude Models on Google Cloud (Google managed). It comes from a separate npm package, not from `@anthropic-ai/sdk`, and you install it with this command:

```bash
npm install @anthropic-ai/vertex-sdk
```

The words "Google managed" matter, because a second offering has a nearly identical name. Claude Models on Google Cloud (Anthropic managed) has its own beta client, `AnthropicGoogleCloud`, in the `@anthropic-ai/google-cloud-sdk` package. If your service is meant for the Google managed offering, `@anthropic-ai/vertex-sdk` and `AnthropicVertex` are the correct pair.